**Decision Guide: Fix It or Ask the Owner? Canva Problems in social-content-engine**

The social-content-engine skill in Anthropic's small-business plugin includes a worked example about Okonkwo Mechanical, a sample HVAC business. It covers four problems in Canva design generation. Claude handles two itself and takes two to the owner. Each calendar row normally gets three candidates (alternative designs), fired in parallel, exported to permanent PNGs and inspected one by one.

**Does the template have more image slots than there are photos? Ask.** This check, the slot inventory, comes before generation. When a two-image before-and-after template had only one photo, Claude asked the owner either to send the missing picture or to switch to a single-image template. Left unchecked, the empty slot would have shown a stock image in a post that appeared complete.

**Did one candidate come back faulty? Fix it.** On row 1, candidate 2 had a headline still in template-default lorem text. Claude regenerated that candidate alone and left the rest of the row as it was. The owner then saw three good options in a single carousel and chose one.

**Is this the session's first rate-limit error? Fix it quietly.** At row 4, Claude waited 60 seconds and retried only the affected candidate, which succeeded. The owner was not told, because a transient spike "costs a minute and no decision."

**Is it the second rate-limit error? Stop and ask.** This did not occur in the example, which describes what would have happened. Claude would halt the run, report which designs were generated and which remained, and offer three choices:

1. One candidate each for the remaining posts, which finishes immediately.
2. A pause, resuming in an hour when quota refills.
3. An end to generation, moving to captions with the designs already made.